When gcloud can't find a service during setup of Claude Models on Google Cloud (Anthropic managed), check which account is running the command. Switch to the account that completed the Marketplace purchase and run `gcloud services enable` again. Contacting your Anthropic account representative is the alternative. This advice covers the Marketplace service that attributes a project's usage to your subscription, `anthropic-managed-claude.cloudpartnerservices.goog`.